# Design Note: Who Controls Roles and Seat Tiers under SCIM in Claude Enterprise

On the Claude Enterprise plan, SCIM provisioning brings two things from an identity provider (IdP) through the WorkOS integration: the members of the SCIM directory and the SCIM groups pushed to WorkOS. Group mappings are a further setting that lets those groups determine members' roles and seat tiers. Whether mappings are on or off decides where control sits.

**Mappings enabled.** Turning them on triggers a sync that updates the full list of members and groups. The mapping then enforces roles and seat tiers for everyone, both newcomers and existing members, and an admin can't override the result by hand.

**Mappings edited.** A change to seat provisioning or seat roles made through a mapping doesn't reach existing members on its own. They aren't resynced automatically, so the admin has to trigger a manual sync. Clicking "Sync" after saving the new mapping recomputes their roles and seat tiers.

**Mappings disabled.** Control returns to the admin, who can again assign roles and seat tiers manually. Existing members hold on to their current roles. Members who join afterward receive the User role, and custom role permissions require changing that role to "Custom."

| State | Who sets roles and seat tiers | Point to remember |
|---|---|---|
| Enabled | The group mapping | No manual overrides |
| Edited | The group mapping | Existing members need a manual sync |
| Disabled | The admin | New members start as User |